**I moved to Claude Opus 5.6 and my forced tool calls now come back as 400s. What should `tool_choice` be instead?**

Use `auto`. Claude Opus 5.6 rejects both forcing types, `any` and `tool`, whatever your thinking settings, as do Opus 5.5, Fable 5.2 and 5.1, Mythos 5.2 and 5.1, and Sonnet 5.6 and 5.5. Every alternative to forcing begins with `tool_choice` left at `auto` in the Messages API request. That option works on all Claude models, and it gives Claude room to think or explain before a tool call, which a forced response skips.

From there, add what your goal calls for: a request for the tool in a `user` message, strict tool use for schema-matching inputs, or structured outputs for a fixed JSON response.